Which models take part decides whether mid-generation guidance from a second Claude model can run under zero data retention. If a Covered Model is involved, for example Claude Opus 5.6, 30-day retention is required unless the organization qualifies to use that model with zero data retention. The rule holds even when the Covered Model only gives advice. Apart from that restriction, the feature is eligible for zero data retention. It is the advisor tool, available in beta on select models.